Two different limits matter when a Claude agent runs tools automatically. One turn may be truncated, and the remedy is to bump `max_tokens` and run that turn again, since the SDK tool runner (beta) permits per-turn retries with changed parameters. The loop as a whole may also go on longer than you want, because it ends only when Claude makes no more tool calls. The runner's setting for capping that overall loop is `max_iterations`.